Owen supports the sales team at a software company. He saved an identifier last month when a Claude Tag Bundle was linked to the team's Slack channel. Today he looks that link up and receives a 404.

The call he used is Get Bundle Target, from the Claude platform's beta organization API. It returns one Bundle Target, the object representing a Bundle's attachment to a Slack channel or workspace:

```
GET /v1/organizations/claude_tag/bundles/{bundle_id}/targets/{target_id}
```

Two situations produce a 404 here. In the first, `target_id` is the identifier of another Bundle's Bundle Target, so it does not match the `bundle_id` in the path. In the second, the Bundle Target was detached. Owen should check that both identifiers belong to the same Bundle, and then consider whether someone detached it.